**What the local session list includes**

`GET /v1/compliance/apps/sessions/local` lists only sessions with at least one captured Claude API call. This Compliance API endpoint covers sessions that Claude Enterprise users run on their machines. A session that ended before capture started for the organization is not listed. For a session already running at that point, `created_at` is the time of its first captured call. A listed session can still contain messages marked as unavailable, for example because Anthropic's data-handling policies withhold their content.